**Matching MCP tools with a Claude Code hook**

To fire a Claude Code hook for every tool of one MCP server, give it a regex matcher such as `mcp__github__.*`. To reach tools across servers, put the wildcard in the server position, as `mcp__.*__write.*` does. Both patterns rely on a naming convention that differs from built-in tools: `mcp__<server>__<tool>`, seen in `mcp__filesystem__read_file` and `mcp__github__search_repositories`. Plugin-bundled servers are the exception to watch, since their server segment is scoped, producing names like `mcp__plugin_my-plugin_db__query`.